**`models:` mapping to a Bedrock inference profile in Claude apps gateway**

The `models:` block of the Claude apps gateway configuration can map a model to a cross-region inference profile ID matching the upstream's geography, for example an `eu.` ID in an EU region. This mapping fixes the case where the gateway sends Amazon Bedrock a bare foundation-model ID that the region doesn't serve on demand. Developers see `model <id> is not available on bedrock`, and the gateway log contains `runs only through an inference profile here`. Gateways before v2.1.295 log AWS's own refusal instead, which includes `with on-demand throughput`.